Half of the replies from a bus timetable assistant show no reasoning on the team's monitoring dashboard, and an alert keeps firing for "thinking disabled". The assistant runs on Claude Haiku 4.5 with thinking enabled and interleaved thinking not enabled. Every flagged reply follows a timetable lookup.

Nothing is broken. In a tool use cycle on the Claude API, Claude thinks on the turn where it requests the tool. After the application passes back the `tool_result`, Claude responds with text only. A new thinking block appears when the next `user` turn arrives outside the tool use cycle, for example when the rider asks another question. The alert should skip replies to tool results.

Interleaved thinking is the exception: it lets Claude think between tool calls and after tool results. It is automatic with adaptive thinking, and under manual extended thinking its support depends on the model.